**Q: I've used lead-alert services before, and all they did was tell me an opportunity existed. Isn't the Pursuit plugin for Claude just another alert feed?**

Pursuit says it goes further than alerts. Its listing in the Claude marketplace puts it this way: "we don't just signal opportunities, we route them into your workflows so you’re constantly generating pipeline." Pipeline here means a seller's flow of prospective deals. By Pursuit's account there are two steps. It first surfaces public sector buying signals for go-to-market (GTM) teams by monitoring 170,000+ public sector entities, and it then routes the opportunities into its users' workflows. The listing does not name the specific workflows or systems involved.